**Two nested keys that never hold a value**

Inside a leaf of Anthropic's Access Transparency transparency log (beta), meaning the hashed entry for one event, two nested keys are `null` every time. One belongs to the object limited to `type` and `email_address`, and the other to the object limited to `type`, `id`, and `parent`. Those shapes apply whenever the served event carries the object. For an event whose resource is served as `{"type": "message", "id": "msg_01HXAMPLE12345678"}`, the leaf contains:

```text
"actor":{"email_address":null,"type":"anthropic_actor"}
"resource_details":{"id":"msg_01HXAMPLE12345678","parent":null,"type":"message"}
```

The always-null keys are `actor.email_address` and `resource_details.parent`.